Kai Zhou's team at Nuro uses Claude Code auto mode, where a classifier replaces per-command approval, to power long-running research agents that hill-climb the evaluation metrics behind its autonomous-driving stack. Overnight, an agent can study false negatives flagged by the evaluation suite, draft a proposal, run experiments and keep iterating on the results. Anthropic's August 2026 article says the approach extends to any task with a clear evaluation method, because the metric tells the agent whether it is improving or regressing. Another Nuro team uses it to shrink the memory footprint of a specific binary.